**Q: I added Claude Code to my dev container and the build died with `Failed to install Node.js and npm`. My base image has no Node. Was I supposed to install it first?**

Normally you don't have to. The Claude Code Dev Container Feature installs Node.js itself when the base image doesn't provide it, and this error means that install failed. To fix it, add the Node feature to the `features` block of `devcontainer.json`, placed above the Claude Code feature:

```json
"features": {
  "ghcr.io/devcontainers/features/node:1": {},
  "ghcr.io/anthropics/devcontainer-features/claude-code:1.0": {}
}
```

Then rebuild the container. In VS Code, that is **Dev Containers: Rebuild Container** in the Command Palette; other tools have their own rebuild action.